After switching her catering company's agent to automatic permissions, a developer sees its file edits go through while each Slack message to the kitchen team still waits for approval. She suspects a misconfiguration.

Nothing is broken. In Claude Managed Agents, `permission_policy: {type: auto}` is set in the `default_config` of the prebuilt toolset, `agent_toolset_20260401`, which holds tools such as `bash`, `read` and `edit`. There the server runs calls that it judges safe, denies high-risk ones and pauses those it cannot judge.

Slack is connected through an MCP server, and those tools belong to `mcp_toolset`. The default permission policy of `mcp_toolset` is `always_ask`, the policy used for tools that a person must review first. The recommendation is to leave `mcp_toolset` at that default even when the prebuilt toolset uses `auto`, so her current setup already matches the suggested configuration.